**Q: One ad trips a flag rule, trips a block rule, and has a third rule undetermined. Which wins in the Claude Cookbook moderation engine?**

Block wins. In the guide "Content policy enforcement with Claude", the Python function `evaluate(rules, fields, context=None)` runs every rule and then picks one decision by precedence. Any fired rule with action `block` gives `block`. Failing that, any fired rule gives `flag`. With nothing fired, any rule whose outcome is unknown gives `needs_review`, and only when none of those apply is the decision `approve`:

```python
if any(r.action == "block" for r in fired): decision = "block"
elif fired: decision = "flag"
elif unknown: decision = "needs_review"
else: decision = "approve"
```

Here `fired` and `unknown` are the lists of rule results with those outcomes.